**No thread ID means the main thread, right?**

*I figured a bare interrupt in a multiagent Claude Managed Agents session targets the primary thread by default and lets the subagents carry on. TypeScript:*

```ts
await client.beta.sessions.events.send(sessionId, {
  events: [{ type: 'user.interrupt' }],
});
```

That assumption is wrong. Without `session_thread_id`, the interrupt isn't primary-only: it reaches every thread that hasn't been archived, and the primary is just one of them. The code above therefore halts the subagents too. To stop only one thread, pass that thread's `session_thread_id`. A session whose threads are all paused at its budget cap is the exception, because there the interrupt is accepted and ignored.